**Q: I'm curious what the anthropics/healthcare fraud-detection skill has on utilization and enrollment. What does it pull, and how often is each set released?**

A: All of it comes from the data.cms.gov catalog. Detector D7, one of the skill's deterministic claim checks, uses two groups: annual Part B utilization benchmarks (`partb_by_provider*`, `psps`, `partb_by_geography`) and monthly PECOS enrollment with a specialty map (`ffs_enrollment`, `taxonomy_crosswalk`). D15 uses annual DMEPOS utilization in `dmepos_by_supplier` and `dmepos_by_referrer`. D16 uses annual Part D prescribing data in `partd_by_provider`. D17 uses `market_saturation_county`, a semiannual table of provider density versus beneficiaries.